Model Context Protocol (MCP) servers may return any valid JSON, so the schema describing a tool's result needs to cover more than objects: a list, a single primitive value or a composition of schemas. The TypeScript SDK reference implementation of proposal SEP-2106 (created 2026-01-06, Final) permits all of these in `outputSchema`, which accepts whatever valid JSON Schema object the tool author writes. This is looser than `inputSchema`, the argument schema, where `type: "object"` is kept. For array or primitive results, SEP-2106 requires the serialized JSON in a `TextContent` block as well, for interoperability with pre-SEP clients.